A grant writer at a community arts group has spent twenty minutes trying to put into words what makes her best donor thank-you letters good. Her list of adjectives keeps growing, and she doubts it captures the real standard.

She is describing a Claude Skill, a packaged approach that Claude will apply whenever she asks for such a letter. When describing a skill for Claude to create, pasting one real output she was happy with tells Claude more about her quality bar than any description of that bar. So she stops listing adjectives and pastes her strongest letter into the request, alongside the format she wants and the tone for her readers.

That same letter later serves as the yardstick when she tests the skill. Skills are available on Free, Pro, Max, Ultra, Team and Enterprise plans and need Code execution and file creation turned on.